`app.sendMessage` is the MCP Apps SDK method that sends Claude a message from an MCP App's view, which is one rendered instance of the app's UI in Claude. It's called in the view's script and takes two fields. `role` is set to `"user"`, and `content` carries the message as `text` blocks. The call reaches Claude as a `ui/message` request. In TypeScript, where `app` is a connected `App` instance from `@modelcontextprotocol/ext-apps`:

```ts
await app.sendMessage({
  role: "user",
  content: [
    { type: "text", text: "Plan three dinners from this shopping list: milk, eggs, rice, and spinach." }
  ]
});
```